**We call Claude through a cloud provider. Is the text editor tool limited to Anthropic's own API, or still in beta elsewhere?**

It is neither exclusive nor beta. The text editor tool (`str_replace_based_edit_tool`), which lets Claude view and modify files through commands your application executes, has stable status on the Claude API and on the major cloud routes. On the AWS side, that covers Amazon Bedrock, including bedrock-runtime, and Claude Platform on AWS. For Google, it covers Claude Models on Google Cloud in both the Anthropic managed and the Google managed forms. Microsoft Foundry is stable too. On each of these platforms the tool is client-side, so the file reads and edits happen in your environment.